**Runbook wording check: "`lapsed` = attestation expired, extend the date." Right?**

*I'm drafting our on-call notes for Security posture alerts and want to confirm this line before it ships.*

That line needs rewriting. In the Compliance API Activity Feed, an `org_security_control_attestation_updated` activity with `action == "lapsed"` reports an attestation that ended automatically because something about the control moved: its check result, or its current value, differs from the one the attestation was saved on. The attestation's end date, `review_date`, passing is not what `lapsed` reports.

A more accurate note would read: "`lapsed`: the control no longer matches what was attested. Review the control named in the activity." Add that the activity can come late.